**How to prepare a Claude Enterprise rollout of unified chat and Cowork**

The unified Claude experience merges Claude chat and Claude Cowork into one Claude. These steps are for a Claude Enterprise admin planning its rollout.

1. **Check for zero data retention.** Organizations that use zero data retention for Claude Code stay on their current configuration.
2. **Review what is already approved.** Where Claude chat has been approved, the unified experience builds on the enterprise controls in place, including single sign-on (SSO) and the Compliance API. According to Anthropic, encryption in transit and at rest continues, and data is not used for model training by default.
3. **Open Organization settings.** Admins manage the rollout there.
4. **Decide access by role.** Claude Enterprise admins control who gets the unified experience on the basis of role.
5. **Assign models to roles.** Model entitlements determine which models each role can use.
6. **Set monetary bounds.** Spend limits can be placed at three levels: organization, group, and member. To give a group a single shared monthly amount that it draws from, use a pooled group budget.
7. **Tell team members what they keep.** Their chats, projects, connectors, skills, and plugins carry over to the new experience.

Anthropic publishes an admin setup guide with the details, and it said in its October 23, 2026 announcement that existing Claude Enterprise customers would receive an email about the rollout for their organization.